`await asyncio.shield(task)` is how the example Python webhook handler for self-hosted Claude Managed Agents workers (beta) waits for queued work. The `task` runs `run_queued_work()`, the coroutine that drains the queue. Once the task completes, the handler answers 200 with `{"status": "ok"}`. The shield keeps a dropped or timed-out delivery from canceling the work item. Should the wait raise `asyncio.CancelledError`, the answer is 503 with `{"status": "shutting down"}`.

```python
task = asyncio.create_task(run_queued_work())
inflight.add(task)
task.add_done_callback(inflight.discard)
try:
    await asyncio.shield(task)
except asyncio.CancelledError:
    return {"status": "shutting down"}, 503
return {"status": "ok"}, 200
```